After a long morning in Claude Code, a mobile developer named Aiko reaches her limit. Her plan is to open claude.ai in the browser and carry on there, with Claude Desktop as a third reserve. That workaround won't give her extra room. Usage of all Claude product surfaces, namely claude.ai, Claude Code and Claude Desktop, counts toward the same usage limit, which is the amount she can interact with Claude over a given period. The morning's coding and any chat in the browser or desktop app draw on one shared allowance. Aiko can wait for the limit to reset, or, on a paid plan such as Pro, Max, Ultra, Team or seat-based Enterprise, look at purchasing usage credits.